`anthropic_beta_rbac_groups` is a data source in the Anthropic Terraform provider, which is in public beta and manages an Anthropic organization and Claude Managed Agents resources as code. The data source returns RBAC (role-based access control) Groups through `items`, a read-only attribute of type Attributes List. `terraform init` installs the provider from the Terraform Registry for any configuration that uses its official source address:

```hcl
source = "anthropics/anthropic"
```

Because the provider is beta pre-release software, breaking changes may require updates to a configuration.